**Q: Each network has its own quirks, like the labels a subreddit lets you put on posts. Can Postiz look those options up for me?**

It can. The Postiz plugin for Claude Code includes platform-specific settings discovery, which means finding the options that belong to one particular network. The subreddit labels you describe are called Reddit flairs, and they are one of the two examples in the plugin's claude.com marketplace listing. YouTube playlists are the other. To check flairs, you can use the listing's sample prompt: "What Reddit flairs are available for my connected subreddit?" That prompt refers to a subreddit you have connected, and you need `POSTIZ_API_KEY` set before using the plugin.